**Boolean fields in Claude Code skill frontmatter**

Boolean fields are the on-or-off settings in the YAML frontmatter of a Claude Code skill's `SKILL.md`, such as `disable-model-invocation`. They take `true` and `false`, and they also accept `yes`, `no`, `on`, `off`, `1` and `0` in any letter case. The following frontmatter is therefore an accepted way to set the field:

```yaml
---
description: What this skill does
disable-model-invocation: yes
---
```